The `fetch` client option of the Anthropic TypeScript SDK supplies the function used for HTTP requests. Without it, the library requires a global `fetch` function to be defined. In the code below, `my-fetch` stands for your own implementation:

```typescript
import fetch from "my-fetch";

const client = new Anthropic({ fetch });
```

Polyfilling the global is the other route to a different `fetch`, done by assigning `globalThis.fetch = fetch;` after the same import.